**Tool Reference: The Nine Tools of the OpenText SDP Plugin**

The OpenText SDP plugin on the Claude marketplace links AI assistants with OpenText delivery products. Through it, an assistant can securely search work items and delivery data, create them, and update them. After the plugin's Model Context Protocol (MCP) server is enabled, AI tools can both read from and write to the user's backlog, work items, and delivery data in real time.

Nine tools come with the plugin. Sorting them by the verb that starts each name makes the set easier to remember.

Six names begin with `get`:

- `get_entities`
- `get_entity`
- `get_entity_field_metadata`
- `get_entity_labels`
- `get_entity_type_metadata`
- `get_entity_types`

The remaining three each begin with a different verb:

- `add_comment`
- `create_entity`
- `update_entity`

Several patterns in the names help with exact recall. Eight of the nine contain the word "entity" or "entities", and `add_comment` is the only one that does not. Two end in `metadata`, namely `get_entity_field_metadata` and `get_entity_type_metadata`. The pair `get_entity` and `get_entities` differs only in singular and plural form, and `get_entity_types` is a separate tool from `get_entity_type_metadata` despite the similar wording.

The names line up with the access that OpenText SDP grants once enabled. The six `get` names correspond to the read side of that access, while the verbs in `add_comment`, `create_entity`, and `update_entity` correspond to the write side.